**My plan was to tag certain requests so that only our research pipeline runs under Enterprise Frontier Safeguards, while the customer chatbot carries on as before. What's the right way to split them?**

Split them by workspace rather than by request. On Claude Platform, Enterprise Frontier Safeguards (EFS, currently in beta) takes hold of an entire workspace: once active, it applies to all requests to all models sent there. If the pipeline and the chatbot share that workspace, both are on EFS.

Put the research pipeline in a workspace configured for EFS and keep the chatbot in a separate one that isn't. Each service then sends the Developer API key or workspace ID for its own workspace, and that choice decides which treatment its requests receive.